Server, dispatcher, and sandbox resources of self-hosted Claude Managed Agents can be picked out on Kubernetes by role, which is how the upgrade's shutdown commands find them. Running `server=$(kubectl -n cma-server get deployment -l anthropic.com/role=server -o jsonpath='{.items[*].metadata.name}')` stores the server's Deployment name, and a result with nothing in it is a reason to confirm the cluster that `kubectl` targets. The values `dispatcher` and `sandbox` select the other pods through the same label, `anthropic.com/role`.